# Worked Example: Starting a Read-Only Tool Mid-Stream with the Claude API

An inventory assistant streams its responses from the Claude API. It has two tools: `lookup_stock`, which only reads, and `place_order`, which changes data. Each model call in a multi-turn agent pays its own time to first token (TTFT), the wait before output begins, so call count often dominates latency. This team has already removed the calls it could and now wants work to overlap.

Suppose one streamed response contains a `lookup_stock` call followed by a `place_order` call.

1. The `lookup_stock` call finishes streaming, marked by its own `content_block_stop` event. The rest of the response is still on its way.
2. The loop parses the call's input and validates it against the schema of `lookup_stock`. Only after it passes does the loop start the lookup.
3. The `place_order` call reaches its `content_block_stop` event. The loop doesn't start it. Ordinarily the stop reason, which states why a response ended, is checked before any tool runs. The early start is an intentional exception, confined to independent, read-only tools.
4. The response ends and the loop reads the stop reason. With `tool_use`, the early lookup result is kept. With anything else, it is thrown away.

The final check in Python, using the application's own variable names:

```python
def settle(stop_reason, early_results):
    if stop_reason != "tool_use":
        return {}
    return early_results
```

The team then finds that the stock service itself is slow and that the same items are looked up repeatedly. It caches those results and adds a timeout to the tool. If the lookup stays slow, async tools would let the application answer the call right away so that Claude keeps working while the lookup runs.